`managed-agents-2026-04-01`, a beta header, has to be sent when a developer uses web domain restrictions in Claude Managed Agents. Those restrictions are the `allowed_domains` and `blocked_domains` lists that decide which hosts the `web_search` and `web_fetch` tools may reach. No other beta header is listed as required for the feature. The header is tied to Managed Agents alone, where the feature is in Beta, and it is not listed for the Messages API, where the same lists are Available.